**Checking whether a RAG system answers correctly**

To learn whether a retrieval augmented generation (RAG) pipeline produces right answers, a second model can act as a judge, reading the pipeline's output beside a reference answer. Its reply holds reasoning in `<explanation>` and a `true` or `false` verdict in `<is_correct>`, both wrapped in `<content>`. A failing verdict has this shape:

```xml
<content><explanation>...</explanation><is_correct>false</is_correct></content>
```

Anthropic's Claude Cookbook guide "Retrieval augmented generation", dated July 2, 2024, calls this the end-to-end evaluation. It covered 100 questions, with Claude 3.5 Sonnet judging answers written by Claude 3 Haiku.